**Reading a List RBAC Role Permissions response**

The Claude API's List RBAC Role Permissions endpoint reports what one RBAC (role-based access control) Role grants. It belongs to the RBAC Roles API, which only Claude Enterprise organizations can use. A successful HTTP 200 response has this shape:

```json
{
  "data": [
    {
      "action": "use",
      "resource": {
        "organization_id": "3c4f5e6d-7a8b-49c0-9d1e-2f3a4b5c6d7e",
        "type": "organization"
      },
      "type": "rbac_role_permission"
    }
  ],
  "has_more": true,
  "next_page": "eyJjdXJzb3IiOiAicmJhY19yb2xlXzAxIn0"
}
```

The outer object consists of `data`, `has_more` and `next_page`. One of these carries the content and the other two describe pagination.

Every element of `data` is a single permission with three parts. The `action` string names what is granted, the `resource` object names what the grant applies to, and `type` is always `"rbac_role_permission"`.

A second `type` field appears inside `resource`, and it has a different job. The resource is a tagged union, meaning that its `type` names the kind of resource and determines which identifier fields are present. In the response above the resource type is `"organization"`, so the identifier is `organization_id`, the UUID of the organization that the permission applies to. Other kinds of resource, such as `connector_tool`, carry other identifiers.

Because `has_more` is `true` here, the role has more permissions than this page shows. The `next_page` value is an opaque cursor, a token that the client passes back unchanged as the `page` query parameter on the next request.